An effort sweep means measuring an application's performance at a range of Claude's effort levels, effort being the setting for how hard Claude works. Anthropic recommends it as a way to understand the cost-performance tradeoff for a particular task. The shape of the result is informative: on a non-saturated evaluation, a flat performance-cost curve across effort levels suggests that the task is not bound by thinking compute, so increasing effort is not beneficial.